**User Profiles API**

The User Profiles API is part of the beta API reference on platform.claude.com. It is meant for platforms that serve their own end customers. A platform registers each of those customers as a user profile, and each request that the platform makes can then name the customer it is for. The reference groups the API's endpoints under the path below and points newcomers to the User profiles guide as the place to get started.

```
/v1/user_profiles
```